"Where do I tell Anthropic that our bucket exists?" asks an admin at an event-ticketing company that runs a Claude seat-finder. He has an AWS account ready and expects some registration form.

The Claude Console keeps such a record, called a storage destination. It is the Console's entry for a customer's bucket under customer-owned storage, a feature of Enterprise Frontier Safeguards (EFS, in beta) that keeps a workspace's Sealed Safety Data in the customer's own cloud account.

An Organization Admin creates one for an Amazon S3 bucket this way:

1. Open the Data retention page at `https://platform.claude.com/data-controls/retention`.
2. Select **Organization** at the top of the page.
3. Under **Storage destinations**, click **Connect storage**.

If he starts the dialog and leaves partway, for example to wait for a colleague to run the setup file in AWS, he returns with **Finish setup** instead.